**Q: Claude apps gateway admin here. Our identity provider sends groups as a list of objects, and I want sign-in to give our proxy the provider's hostname. Options?**

Claude Code 2.1.331 (November 23, 2026) added one Claude apps gateway option for each need.

For groups, it added `oidc.groups_jsonpath`, which reads groups from the matching entries of a list of objects. It accepts only a small subset of JSONPath (RFC 9535), not the full query language.

For the proxy, it added `CLAUDE_GATEWAY_IDP_CONNECT_BY_HOSTNAME=1`. When the gateway also has `oidc.use_proxy: true`, sign-in requests hand the proxy the hostname of an `https` identity provider (IdP), even with `NO_PROXY` set. Both conditions matter: the variable works together with `oidc.use_proxy: true`, and it concerns an IdP on `https`.